**Q: Do I really have to list every single tool from an MCP server by name before my Claude Agent SDK agent can use them? I want it to have all of them.**

No, one wildcard entry covers the whole server. Add an entry of the form `mcp__<server-name>__*` to `allowedTools` in TypeScript, or to `allowed_tools` in Python, and the Claude Agent SDK permits all tools from that Model Context Protocol (MCP) server. The server name is the key you gave it in your MCP server configuration.

For a server configured as `filesystem`, in TypeScript:

```typescript
allowedTools: ["mcp__filesystem__*"]
```

For a server configured as `claude-code-docs`, in Python:

```python
allowed_tools=["mcp__claude-code-docs__*"]
```

Note the double underscores on both sides of the server name.